Two groups are named as the audience for one crypto tax connector on the Claude marketplace. The first is people whose portfolios are "messy", with years of history, more than one exchange and DeFi activity on several chains. The second is accountants who reconcile a client's data before lodgement, for whom the listing claims equal usefulness. The connector making these claims is Summ.